Priya, a wedding planner, keeps vendors, seating and budget in separate parts of one doc in Claude Docs. Her mouse battery died, and she needs to jump from vendors to seating.

Those parts are doc tabs, a name that keeps them distinct from the Tab key, and Claude Docs has a list of them that she can open by keyboard. She presses Escape to leave the text, and then presses Return (Enter on Windows) on the doc tabs button. If focus isn't already on a doc tab after that, she presses Tab until she reaches the list.

One exception applies. When the list of doc tabs is already shown beside the text, the doc tabs button doesn't open it. In that layout, Priya presses Tab from the doc's toolbar to reach the list instead.